Before applying the usual expiry and renewal steps to an existing Claude Enterprise MCP tunnel, look at its page in claude.ai. Does it carry **Beta token** or a **Beta** badge? Is the **Connect tokens** section missing? A yes to either question means the tunnel dates from the research preview, and your starting point is the upgrade guidance for research preview tunnels. Only a credential leak should be handled earlier than that.